**Staged journal entries and the close package file**

Journal entry (JE) drafts prepared by Anthropic's Month-End Closer managed-agent template are only staged; they do not get posted to the general ledger (GL). The file that comes out of the template, which lives in the anthropics/financial-services repository, is a close package in the `./out/` directory, named by entity and period as `./out/close-package-<entity>-<period>.xlsx`. The worker responsible for producing that `.xlsx` file is `poster`.